**Two causes behind `invalid or malformed`**

`fallback_credit_token: invalid or malformed` points to a token that no longer has the value the refusal delivered: it was either changed or cut off. The response is a 400 `invalid_request_error` from Claude Platform's fallback credit beta (header `fallback-credit-2026-07-01`), where a refusal's token is presented on a retry to another model so the conversation's caching isn't paid for twice. When the original value is still available, resend it exactly as received. Otherwise the retry can go ahead with no token at all.